Thinking titles give a Claude API application a way to show status during the pause that precedes a late thinking summary. That pause occurs on Claude Opus 5.6 and Claude Sonnet 5.6, which send the summary requested by `"display": "summarized"` only after the reasoning has ended. Streaming code has no summary to print until then, and thinking titles are the feature intended to cover the interval.